**Q: A coworker told me Anthropic's TypeScript repo only covers Bedrock and Vertex besides the main client, with nothing for Foundry. Is that right?**

Your coworker's information is out of date. The Anthropic TypeScript SDK repository (anthropic-sdk-typescript) added a Foundry SDK in version 0.70.0, released on 2025-11-18. It was the one feature listed for that release, which fell between 0.69.0 (2025-11-14, the structured outputs beta) and 0.71.0 (2025-11-24, Claude Opus 4.5 support).

Anyone who last looked at the repository before 18 November 2025 would have missed it. For Foundry work in TypeScript, 0.70.0 is the release that marks the start of the Foundry SDK.